Olga edits technical manuals with an agent and is tired of confirming each small file change, but she doesn't want everything waved through. She needs to know what each setting does with a request.

The Claude Agent SDK applies the active permission mode as the fourth step of evaluation, after hooks, deny rules, and ask rules:

- `acceptEdits`: Claude Code approves a defined set of file operations.
- `default` and `dontAsk`: the call goes on to the allow rules. If nothing resolves it, `default` reaches the `canUseTool` approval callback, while `dontAsk` skips that step.
- `plan`: some calls reach `canUseTool`, and others can go to auto mode's classifier instead.

`acceptEdits` suits her editing sessions. In TypeScript:

```typescript
permissionMode: 'acceptEdits'
```

Her deny and ask rules are still checked before the mode approves anything.